**Q: The Fable usage-credits prompt in Claude Code expired while I was away. I assume it either sent my request anyway or moved me to a different model?**

Neither happened. When the mid-session prompt reaches its `dialogExpiry` deadline (five minutes by default), Claude Code ends the turn without sending the request, and your model stays as it was. You'll see the prompt again with your next message on Fable.

The deadline can apply in sessions with Remote Control connected, split-pane teammate sessions, background sessions, and Agent SDK applications such as VS Code. Sending a message while the prompt is still open can end the turn in the same way, so answer the prompt first if you want the request to go through.